Event photos at a wedding-planning app are about to get Claude-written album titles. The developer's earlier projects all began by generating a credential in the Claude Console, but this employer set up its Claude access on AWS. She needs to know where the credential comes from this time.

Her company uses Claude Platform on AWS, which has its own API keys. Those keys are created in the AWS Console, so that's where she goes to make one.

This is a special case of the usual arrangement. A Developer API key, the secret sent with each request to call Claude, is normally created on the API keys page in the Claude Console (`platform.claude.com/keys/api-keys`). For Claude Platform on AWS, how to send the key is described under API key authentication on the Claude Platform on AWS documentation page.